Three moments in a Claude Code session each have their own hook event. Adding sprint context or other dynamic context, or validating a request, happens as the user submits a prompt, through UserPromptSubmit. Checking what a subagent produced or kicking off follow-up actions happens once that subagent completes, through SubagentStop. Confirming that a task is done, running tests or producing a summary happens when Claude has finished its response, through Stop.